**Retention period for Claude Tag sessions**, an Enterprise plan setting, can leave follow-up work after it deletes an inactive session in Slack. An old thread, or a channel with **Respond automatically** on, may need a mention before Claude responds again. Members may need to allow their personal connectors in a channel again. A paused routine, meaning a scheduled or run-once task, may need to be set up again if it ran in the deleted session. Work that a session hasn't pushed from a self-hosted runner can be lost.